**Agent Platform refuses the gateway's model requests**

When the requests that Claude apps gateway forwards to Google Cloud's Agent Platform return `403 PERMISSION_DENIED`, two explanations are worth checking. The requested Claude model may not be enabled for the project, which you correct by enabling each model in Model Garden. Alternatively, the gateway may be running under the wrong identity. On GKE the remedy is the Workload Identity binding, and on Cloud Run it is the `--service-account` flag of `gcloud run deploy`. In both cases the runtime should end up using the `claude-gateway` service account.